**Is there a special request format for private servers?**

No new request shape is needed when the Messages API calls a private Model Context Protocol (MCP) server over an MCP tunnel (research preview on Claude Platform). You list the server as you would any remote one and point it at an address such as `https://echo.YOUR_TUNNEL_DOMAIN_HERE/mcp`, whose host follows the pattern `<subdomain>.<your-tunnel-domain>`. That address is all the tunnel changes. The place for it is the `mcp_servers` array, written in ordinary MCP connector format:

```json
{"type": "url", "url": "https://echo.YOUR_TUNNEL_DOMAIN_HERE/mcp", "name": "echo"}
```